The history loop in the Python Streamlit app of Anthropic's Claude customer support example applies two filters. The slice `[2:]` drops the first two messages, which are the seeded task instructions and the assistant's acknowledgment. The `isinstance` test lets through only messages whose content is a string, which leaves out tool use blocks. Each remaining message is drawn as Markdown under its role.

```python
for message in st.session_state.messages[2:]:
    if isinstance(message["content"], str):
        with st.chat_message(message["role"]):
            st.markdown(message["content"])
```